**Q: I figured client-side refusal fallback was only for the Fable and Mythos lines. We run claude-haiku-5-5 and claude-sonnet-5-6. Are we out of luck?**

A: Both of your models are supported. Client-side refusal fallback, the beta middleware in the Claude SDKs that retries a refused request on another model, lists twelve supported models across five families:

| Family | Model IDs |
| --- | --- |
| Haiku | `claude-haiku-5-5` |
| Sonnet | `claude-sonnet-5-5`, `claude-sonnet-5-6` |
| Opus | `claude-opus-5`, `claude-opus-5-5`, `claude-opus-5-6` |
| Fable | `claude-fable-5`, `claude-fable-5-1`, `claude-fable-5-2` |
| Mythos | `claude-mythos-5`, `claude-mythos-5-1`, `claude-mythos-5-2` |

Fable and Mythos account for six of the twelve, and the remaining six are the Opus, Sonnet and Haiku models shown.